**Where risk detection runs and who pays for it**

Two systems take part when self-hosted Claude Managed Agents looks for risky agent behavior. The first is your own server, whose console is where an administrator sets up the risk detection feature and picks the agents that it covers. The second is your inference provider, the service that the server calls to run Claude models. A risk detection check reviews the sessions of the selected agents by sending recent session content to that provider, and it reports its findings per risk and agent. Those calls appear on your bill.

The three prerequisites follow this division. On the server side, the installed release of self-hosted Claude Managed Agents must include risk detection, and an older release has to be upgraded first. On the human side, the person who does the setup needs the `admin` role in the console. On the provider side, the server's inference credential must be able to call Claude Haiku 5.5, whose model ID is `claude-haiku-5-5`.

Timing matters because nothing separates enabling the feature from spending money on it. The last setup button, **Turn on for all agents**, launches the first check immediately. From that click, the content of recent sessions goes to the inference provider and the billed calls begin. An agent that should stay out of the review therefore has to be unchecked in the agent list before the button is pressed.

Results arrive more slowly than the check starts. A check can take several minutes, and for that whole period the console's **Risk detection** page reads **Check running**. Seeing that label shortly after setup means that the check is still in progress.